Building usage history is what lifts the reduced limits that some new or lightly used Claude API organizations begin with, and the increase happens automatically. Anthropic keeps those initial limits below the standard ones as a measure against fraud and abuse during the period in which an account's history is established. The usage tier that carries them is the Evaluation tier.